For a quick printout of what a Claude Managed Agents session has recorded, a Java developer can poll its events instead of holding a live stream open. Polling takes one `for` loop with the Anthropic Java SDK, using the beta `list` call and its auto pager:

```java
for (var event : client.beta().sessions().events().list(session.id()).autoPager()) {
    System.out.println(event.type() + ": " + event);
}
```

Each pass prints the kind of event first, taken from `event.type()`, and follows it with the full event. The only argument is the session's id, from `session.id()`.